**Q: When a domain entry collides with one that's already in the Bundle, do I have to list everything and diff to find the culprit?**

No, the Claude Tag API hands you the ID. Read `error.details.domain_id` in the error response: it identifies the existing entry. The response has status `409`, the code `domain_already_exists`, and this message:

```text
another Bundle Domain of the bundle has the same match and action
```

"Bundle Domain" is the message's term for a domain entry. Both kinds of request can cause the error: adding an entry, or updating one so that its `match` and `action` equal those of another entry in the same Bundle. The API is a beta for Claude Enterprise organizations only.